# Glossary: terms for streaming tool input on the Claude API

**Standard buffered streaming.** The default treatment of tool input in a streaming request. The API holds each parameter value and validates it before sending it, so a client sees none of a large parameter until Claude has generated all of it. A tool gets this mode when `eager_input_streaming` is left out and the request carries no `fine-grained-tool-streaming-2025-05-14` beta header.

**Fine-grained tool streaming.** The alternative mode, which skips server-side buffering and JSON validation. What the client receives may be partial or invalid JSON.

**`eager_input_streaming`.** An optional field on a user-defined tool's definition. A value of `true` selects fine-grained streaming for that tool alone, so it is set on each tool that needs it. The request must also have streaming enabled.

**`fine-grained-tool-streaming-2025-05-14`.** The beta header that the per-tool field replaces. When a request still sends it, every tool with the field unset streams fine-grained, and a tool marked `eager_input_streaming: false` stays buffered. The API rejects the header in combination with a computer use or browser use toolset entry.

**Stop reason.** The value that says why a response ended. With `max_tokens`, a tool parameter may have been cut off midway, leaving incomplete JSON.

**Strict tool.** A tool whose input can arrive in larger parts, or all at once when the call ends, even when fine-grained streaming is on.

**Open block.** A strict tool call's content block that stays open with truncated input. Run the tool only if the stop reason is `tool_use`, and keep an open block out of the next request.